The application span, in OpenTelemetry tracing for the Anthropic PHP SDK, is a span that your own PHP code starts, and it serves as the outer layer of a three-level hierarchy. When an SDK call is made from inside it, the application span contains the SDK span, and the SDK span contains the API span. This containment is what connects Claude API spans to the application's own traces.